**A 409 from a duplicate federation rule name**

A 409 comes back when a federation rule is given a name that another rule in the same Anthropic organization already has, because uniqueness applies across the organization. The identifier also has a fixed format: it is a slug, so only lowercase letters, digits and hyphens belong in it, as in `prod-deploy-pipeline`. Both constraints apply to the required `name` argument of `anthropic_federation_rule` in the Anthropic Terraform provider, which is in public beta.

```terraform
name = "prod-deploy-pipeline"
```